**Pinned projects missing after an early migration**

Arjun, a data scientist, was among the first whose history was carried to a new Claude Desktop third-party (3P) configuration. His pinned projects and the groups he had sorted sessions into didn't come along, and he began recreating them from memory.

His automatic copy of earlier third-party sessions ran on a version before 5.11492.0, which left out some items. An update can supply several that never arrived. The first time the app starts on 5.1231.0 or later, it brings the sidebar pins of his projects and the custom groups of his sessions.

More comes if the automatic copy is still on. The app then brings earlier versions of his live artifacts too. For someone who had no earlier sessions, it also brings projects, scheduled tasks, and instructions. Items that already arrived aren't changed by the update.